Pasting and importing a new key set doesn't finish the job in a Keycloak realm that accepts workload authorization grants from self-hosted Claude Managed Agents. A key the deployment dropped can still work after the set has been replaced in the identity provider and in the deployment's client. Make both replacements without delay, and follow them with the step that prevents this: clicking **Save** on the **Settings** tab of the deployment's client.